**Design note: neighbors of the MCP file input descriptor**

The MCP (Model Context Protocol) File Uploads Working Group is designing a file input descriptor, a declarative marker stating that an input is a file. Its specification work consists of SEPs, or proposals to change the MCP specification, covering those descriptors on tool input schemas and elicitation request schemas, the encoding of file content on the wire, and what hosts are required to do when handling it. The anchoring proposal, SEP-2356, has Draft status in the charter as last changed on 2026-10-21. Three other MCP groups shape the design.

**Reuse in embedded interfaces.** App UIs embedded through MCP Apps may surface file pickers of their own. For that reason the group coordinates with the MCP Apps Working Group, and the descriptor format should be reusable in that setting rather than tied only to a host's native picker.

**Validation on the host.** File content supplied by a user calls for host-side validation requirements, and the group coordinates on these with the Security Interest Group. For general upload hygiene, SEP-2356 points to OWASP ASVS V5.

**Consistency with annotations.** A file input descriptor is a kind of metadata about an input parameter. It should therefore stay consistent with the broader annotation taxonomy of the Tool Annotations Interest Group.

A reviewer of a descriptor design can turn these into three checks: whether an embedded app UI could use the same format, whether the host handling requirements account for validating user-supplied content, and whether the descriptor fits alongside the wider annotation taxonomy.